# Troubleshooting: A Design System Is Missing or Unusable in Claude

**Symptom 1: there is no Design system option.**

First confirm that you are looking in the right places. Claude offers two entry points. In the message box of any conversation, the path is the + menu, then Design system, then New design system. In Settings, the Design systems page lists the ones you can use and has a New design system button.

If the option is absent, work through two causes.

1. **An organization setting.** On Team and Enterprise plans, check this before anything else. Owners control the Design systems template under Organization settings > Artifacts. Enterprise organizations begin with it switched off, so ask an owner to look at it.
2. **Your plan.** Design systems are a beta feature of the Pro, Max, Ultra, Team and Enterprise plans. The Free plan does not have them.

**Symptom 2: a design system is listed, but Claude can't use it in a conversation.**

Open Settings > Design systems and look for a Standalone tag next to it. That tag marks a design system that was built in standalone Claude Design (claude.ai/design) and has not been migrated yet. Claude cannot use a design system in conversations while it is in that state.

The fix is migration, and rebuilding is unnecessary. Migration starts from the Artifacts page, covers the whole organization at once, and leaves the originals as they were. The person who runs it does not have to be an owner of the organization.